Datadog incidents are covered from Claude by a pair of listed tools, one a search tool and the other a get tool:

```
search_datadog_incidents
get_datadog_incident
```

No other tool name in the 24-tool list refers to incidents. The pair is part of the Datadog connector, which Claude's marketplace offers for analyzing, investigating and acting on Datadog telemetry using natural language.